Suppose a junior associate asks Claude to draft a demand letter using the firm's Westlaw research connection, then wonders why no research report arrives. The `cocounsel-legal:deep-research` skill in the CoCounsel Legal plugin lists categories of request that Westlaw Deep Research is not meant for, and drafting legal documents is among them.

For any request in those categories, the skill tells Claude to do two things: briefly explain that the skill isn't the right fit, and point the user to the suggested alternative. In the drafting case the alternative is CoCounsel. A further rule closes the matter: once Claude has suggested an alternative, it is not to attempt to use the Deep Research skill further for that task. The associate should take the letter to the tool that Claude named.